An HTTP 200 reply with the following body shows that a member was removed from an organization through the Claude API:

```json
{
  "id": "user_01WxYzAbCdEfGhJkMnPqRsTu",
  "type": "user_deleted",
  "user_id": "user_01WxYzAbCdEfGhJkMnPqRsTu"
}
```

The object names the deleted object type in `type` and gives the User's ID twice, once in `user_id` and once in the deprecated `id`. Such a body is the success response of the beta Remove User endpoint, reached at `DELETE /v1/organizations/users/{user_id}`.